# Comparison: Build and Error Notification Cards for Zoom Team Chat

Two sample cards in the Zoom plugin's message card reference (from Anthropic's knowledge-work-plugins repository) report opposite outcomes with the same layout. One tells a Zoom Team Chat reader that a build succeeded, and the other raises a service alert. Each has a `head` title, then a status message inside a `section` component, then a `fields` block of details, then an `actions` row of buttons.

| Part | Build notification | Error notification |
|---|---|---|
| `head` text | Build #123 Complete | ⚠️ Service Alert |
| `sidebar_color` | `#10b981` (green) | `#ef4444` (red) |
| Status message | ✅ Build completed successfully | Database connection failed |
| Field keys | Branch, Commit, Duration | Service, Error, Time |
| Buttons | View Logs, Deploy | View Logs, Acknowledge |

A `section` component groups other components in a nested array named `sections`. It can also show a colored sidebar, which is optional and is set by putting a hex value in `sidebar_color`. The error card's version looks like this:

```javascript
{
  "type": "section",
  "sidebar_color": "#ef4444",
  "sections": [
    { "type": "message", "text": "Database connection failed" }
  ]
}
```

Both sidebars come from the reference's list of common colors, where green `#10b981` means success and red `#ef4444` means error. That list also gives orange `#f59e0b` for a warning and blue `#3b82f6` for info.

The details beneath the status line use `fields`, which displays key-value pairs in columns. Its `items` array holds objects such as `{ "key": "Service", "value": "api-prod" }`. A third layout component, `{ "type": "divider" }`, draws a horizontal separator line, though neither of these two samples includes one.